**Q: I've worked with Word's XML before and want to know what to expect in the archive. What does the docx skill's comment script actually write, and do I choose the comment IDs?**

The script picks the IDs for you: `scripts/comment.py`, the comment helper in the docx skill of Anthropic's anthropics/skills repository, assigns comment IDs automatically. As for output, it writes four XML files, `comments.xml`, `commentsExtended.xml`, `commentsIds.xml` and `commentsExtensible.xml`, along with the relationships and the content-type overrides.

The anchoring markers are a separate step. The script prints a `<w:commentRangeStart>`/`<w:commentRangeEnd>`/`<w:commentReference>` snippet for you to add to `word/document.xml`, and the comment is not visible until those markers are in place.